**Decision guide: scoring Brand Voice guidelines built from calls**

Tribe AI's Brand Voice plugin for Claude Cowork draws on documents and on call and meeting transcripts, and scores each guideline section High, Medium or Low.

*How many calls show a language pattern?* A pattern heard in 5+ calls across multiple speakers scores High. One found in 3-4 calls, or coming from a single top performer, scores Medium. With only 1-2 calls, score it Low.

*Where do the voice attributes come from?* Choose High only if the official brand guide contains them and templates or calls demonstrate them too. Attributes in just one document type, or inferred from multiple conversations, are Medium. A single source or indirect evidence makes them Low.

*Are the value propositions written down, used, or both?* The Messaging Framework is High when official materials document them and sales conversations use them consistently. Documentation with no observed use, or observed use with no documentation, gives Medium. A framework extracted from one pitch deck or one call is Low.

*Are AUTHORITATIVE documents missing?* If none are available and the guidelines come primarily from conversational sources, the methodology's transcript-primary scenario applies:

- Voice Attributes derived from 5+ transcripts score Medium, not Low.
- A Messaging Framework drawn from consistent patterns across 5+ calls scores Medium.
- In the aggregate calculation, the weighted average that yields overall confidence, Language Patterns counts for 20% instead of 10%, and Voice Attributes gives up 10%.
- The guideline metadata records: "Guidelines generated primarily from conversational sources — team review recommended to formalize."